**My agent only reads pages from a wiki. The provider offers read-only and read-write keys. Read-write saves me a swap later, so pick that?**

Pick read-only. When you store an API key in a Claude Managed Agents (beta) vault, the agent can do anything that key allows. Permissions beyond what the task needs increase the blast radius if the agent behaves unexpectedly: with a read-write key, edits to the wiki become possible even though the job only calls for reading.

The later swap is cheap anyway, because secret values can be updated on an existing credential without archiving it. For environment-variable credentials, limiting `networking.allowed_hosts` is also strongly recommended. That setting restricts which hosts the secret is substituted for, while the key's own permissions decide what it can do there.